A satellite-imagery ordering bot checks the first answer to every tool call carefully, but follow-up answers come from a separate background worker that skips those checks. When an order fell through, the worker sent Claude an empty failure notice and got a 400 error.

With async tools in the Claude Messages API, that follow-up is a late result: a `tool_result` that comes after a call's first, running result. Most of the errors that the API raises for results apply to late results too. The worker's block had `status: "failed"` and no `content`, which returns ``content cannot be empty if `is_error` is true``.

Run the same checks in both places: `status` is `"running"`, `"completed"` or `"failed"`, `is_error` never sits beside it, and failures have non-empty, text-only `content`. Late results also can't hold `tool_reference` blocks and must come before other content.